**Q: Does the way a PDF reaches Claude, embedded in the request versus uploaded ahead of time, affect its HIPAA status?**

It does. Claude's PDF support is HIPAA eligible, with `/v1/messages` as the applicable endpoint, but the eligibility extends only to PDFs sent inline through the Messages API. PDFs that go through the Files API, meaning uploaded first and then referenced by `file_id`, fall outside it. The two Python document blocks below show the difference, where `pdf_data` is the base64-encoded PDF and `file_upload` is the result of a Files API upload:

```python
# Inline through the Messages API: HIPAA eligible
{
    "type": "document",
    "source": {"type": "base64", "media_type": "application/pdf", "data": pdf_data},
}

# Through the Files API: not covered by HIPAA eligibility
{
    "type": "document",
    "source": {"type": "file", "file_id": file_upload.id},
}
```